When two steps only read data, sending nothing, posting nothing and leaving the ledger untouched, there is no action for a business owner to sign off on. That is why Claude moves straight from building the report with `report-builder` to gathering context with `business-pulse`, without pausing for approval, in the `report-pack` skill of Anthropic's Small Business plugin.